**Plenty of headroom on Claude Opus 5. Can I cut over all traffic tonight?**

*Our dashboards show we sit comfortably under our token limits on `claude-opus-5`, so I figure Claude Fable 5.2 draws from that same allowance.*

That headroom tells you little about the new model. Claude Fable 5.2 (`claude-fable-5-2`) is counted against its own rate limit, apart from the one for Claude Opus 5, and its token limits are lower at each tier. A volume that fits under your Claude Opus 5 limit may not fit under the Claude Fable 5.2 one.

Look up your rate limits for Claude Fable 5.2 and compare them with your production token usage before you redirect traffic from `claude-opus-5`.